Three files feed a robotics club's coding helper on the Claude API: motor-safety rules that only the developer maintains, a preferences file that each student writes for themselves, and an `AGENTS.md` in a shared repository that anyone with access can change. The helper currently concatenates them into one prompt.

Each file belongs somewhere different, depending on who controls it and who trusts it.

- The safety rules are an instruction file under the developer's sole control, so a system message is fine.
- The student expects Claude to follow their own preferences, so that file can go in a user message.
- The shared `AGENTS.md`, which the student would not expect Claude to trust, goes only in a `tool_result` block, the block that returns a tool's output. This applies from its very first version.

A `CLAUDE.md` or stored memory in the same untrusted position is treated like the `AGENTS.md`.